Your application needs a defined path for the moment when Claude Opus 5.6 refuses a request. Decide how the Messages API code reacts, and put a fallback in place as part of the switch. Refusal planning with a fallback is one of the migration steps shared by all starting models, covering both the Opus and the Sonnet models that the checklist supports.